The `video-sdk/linux` skill in the partner-built Zoom plugin for Claude installs the dependencies of the Zoom Video SDK for Linux with apt. The list covers build tools (build-essential, gcc, cmake), two development packages, eight XCB libraries and six further libraries. A separate command adds pulseaudio for headless Linux.

```bash
sudo apt update
sudo apt install -y build-essential gcc cmake libglib2.0-dev liblzma-dev \
    libxcb-image0 libxcb-keysyms1 libxcb-xfixes0 libxcb-xkb1 libxcb-shape0 \
    libxcb-shm0 libxcb-randr0 libxcb-xtest0 libgbm1 libxtst6 libgl1 libnss3 \
    libasound2 libpulse0

# For headless Linux
sudo apt install -y pulseaudio
```